The double-quoted PowerShell here-string, `@"..."@`, a multi-line text literal, produces `config/mcp-proxy.yaml` on Windows in the MCP tunnels quickstart for Claude Platform (research preview):

```powershell
@"
listen_addr: ":8080"
tunnel_domain: $env:TUNNEL_DOMAIN
tls:
  cert_file: /data/tls.crt
  key_file: /data/tls.key
routes:
  echo: http://hello-mcp:9000
"@ | Set-Content -NoNewline -Encoding ascii -Path config/mcp-proxy.yaml
```

`docker-compose.yaml` is written from the single-quoted form, `@'...'@`, instead. It is piped to `Set-Content` with the same `-NoNewline -Encoding ascii` options.